Building a training deck with many near-identical slides, an HR coordinator has been recreating each one from scratch. Claude Slides, the deck template for Claude artifacts on all plans, has editing shortcuts that cut the repetition.

Cmd+D duplicates the object, or duplicates the slide when focus is in the list of thumbnails, which she reaches with F6. On a text box, Cmd+B, Cmd+I, and Cmd+U apply bold, italic, and underline. Cmd+Z undoes and Cmd+Shift+Z redoes. To check small print, Cmd+Plus zooms in and Cmd+Minus zooms out, and Cmd+0 fits the view to the window. Those are the Mac keys. On her Windows desktop at the office, Ctrl replaces Cmd in each one, so duplicating is Ctrl+D, and redo works as either Ctrl+Shift+Z or Ctrl+Y.